**Q: What's `AsAny()` doing in Claude Go examples? Can someone walk me through printing the answer?**

In the Claude API Go SDK, a reply arrives as `response.Content`, a list of content blocks. `block.AsAny()` gives you a value that a Go type switch can match against a concrete block type:

```go
for _, block := range response.Content {
    switch variant := block.AsAny().(type) {
    case anthropic.TextBlock:
        fmt.Println(variant.Text)
    }
}
```

Here `response` is the value returned by `client.Messages.New`. The loop visits each block in turn. When a block is an `anthropic.TextBlock`, `variant` takes that type and `variant.Text` holds the words to print. Blocks of any other type match no case in this switch, so the loop passes over them.